**Q: Code review flagged my Claude Managed Agents (beta) listener as "lossy on flaky networks." All it does is reopen the stream in a retry loop. What's it missing?**

A history fetch and a dedupe step. The Server-Sent Events stream doesn't replay, so a plain retry loop loses everything emitted while it was down. The fix is called the consolidation pattern, and it runs on every connection, the first one as well as each reconnect:

1. Open the SSE stream (`GET /v1/sessions/{id}/events/stream`).
2. Fetch the session's event history (`GET /v1/sessions/{id}/events`) to cover any gap.
3. Yield the history, then the stream, deduplicating by `event.id`.

The two sources overlap on purpose. An event can appear in both, and the ID check keeps it from reaching your handler twice.